**Tool descriptions according to mcp-builder**

The mcp-builder skill in Anthropic's anthropics/skills GitHub repository is a guide for creating MCP (Model Context Protocol) servers, and it specifies what each tool's description should contain. There are three parts. The first is a concise summary of the tool's functionality. The second is a set of parameter descriptions. The third is the return type schema. This applies to every tool implemented during the skill's Phase 2, Implementation.